**I'd like to approve every edit myself, but my coworker wants to start the eval loop and walk away. Does `/claude-api hillclimb` support both styles?**

Both, plus a middle option. Before the loop starts on your Claude app, you pick one of three modes:

- **One round at a time:** propose, run, report, ask again. This suits you, since it lets you steer each change.
- **Until plateau:** the recommended default, and the fit for your coworker. It continues until the target stops improving meaningfully or a guardrail metric regresses outside noise, then reports.
- **N rounds:** you type a number, and it runs that many, reports, and asks whether to continue.

That single choice sets both the stopping condition and the check-in cadence. Between check-ins the loop runs autonomously.